**`javascript_exec` call and its operating rules**

`javascript_exec`, disabled by default in the Claude API's browser use tool, runs `text` in the page context and returns the last expression's value as text. Claude writes an expression, with no `return` statement:

```json
{
  "type": "tool_use",
  "name": "javascript_exec",
  "toolset_name": "browser",
  "input": { "text": "document.title" }
}
```

The code holds the page's full privileges, covering cookies, storage and same-origin requests. Enable it only in sessions without credentials, keep the domain allowlist in force, handle the value as untrusted input and log the emitted code.